**Setup component output: algorithms and lifetimes**

The MCP tunnels setup component (Claude Platform, research preview) generates two certificates with different key types and validity periods.

| Certificate | Key | Validity | Names |
| --- | --- | --- | --- |
| Certificate authority (CA) | ECDSA P-256 | 5 years | — |
| Server | RSA 4096-bit | 90 days | Wildcard Subject Alternative Name (SAN) |

The server certificate is the one that the tunnel proxy presents during inner TLS.